**Carrying trace context to the Claude API from a custom Ruby HTTP client**

Not every Ruby application uses the Anthropic SDK; some reach the Claude API with raw HTTP or a different client. Their API spans can still be connected to the application's OpenTelemetry trace, with the request headers carrying the link. While one of the application's spans is active, its trace context is injected into the headers that the request will use. The call that does this is `inject(headers)` on the `TraceContext` text map propagator.

```ruby
tracer.in_span("summarize_issues") do
  OpenTelemetry::Trace::Propagation::TraceContext.text_map_propagator.inject(headers)
  # send the HTTP request to the Claude API with these headers
end
```